Closing "the most recently opened phase" is a fragile way to track a dynamic workflow run in Claude Managed Agents (beta), because a client should accept more than one open phase even though phases run one at a time today. The `workflow_run.phase_ended` event supplies what is needed to close the right one. Alongside `workflow_run_id` and `workflow_run_phase_id`, it includes a field that points back to the phase's start, named `phase_started_id`.